**Ten minutes is far too long for my web app to wait on Claude. What are my choices for shortening it in the Anthropic Python SDK?**

Use the `timeout` option. It takes either a float, counted in seconds, or an `httpx2.Timeout` object when you want separate read, write and connect limits. A value on the client becomes the default for all requests, and `with_options()` overrides it for one request.

```python
import httpx2
from anthropic import Anthropic

# 20-second default for all requests
client = Anthropic(timeout=20.0)

# Finer control
client = Anthropic(
    timeout=httpx2.Timeout(60.0, read=5.0, write=10.0, connect=2.0),
)

# 5 seconds for this request
client.with_options(timeout=5.0).messages.create(
    max_tokens=1024,
    messages=[{"role": "user", "content": "Say hello."}],
    model="claude-opus-5-6",
)
```

The package to import for the object form is `httpx2`, with the 2 in the name.